# Troubleshooting: label blocking blocks too little or too much

This entry covers the `sensitivityLabels` list on Claude Desktop's local Microsoft 365 connector, which blocks files and email that carry listed Microsoft Purview sensitivity labels. Two files in Claude Desktop's logs directory matter: the app's `main.log` and the connector's log, `mcp-server-office365-builtin.log`.

## Symptom: Claude reads an item that carries a listed label

Three causes are worth checking:

1. **Placement or spelling.** The list sits inside `toolPolicy`, on another kind of entry, or under a misspelled field name.
2. **App version.** The device runs an earlier Claude Desktop version. Files are checked from 2.37337.1 and email from 5.1231.0.
3. **What Microsoft reported.** Microsoft returned no label for the item, or a different one.

Start in `main.log` and search for a line that names the list's field exactly as you spelled it. Next, open the connector's log and find the line for the item: `read_sensitivity_labels_observed` for a file, `mail_sensitivity_label_checked` for an email. Compare that line's `observedLabelIds` with the GUIDs in your list.

When a file shows no label at all, confirm that sensitivity labels are enabled for SharePoint and OneDrive files. Microsoft explains that setting at https://learn.microsoft.com/en-us/purview/sensitivity-labels-sharepoint-onedrive-files.

## Symptom: an item with no listed label is blocked

The connector couldn't read the item's label. Once a list is set, any checked item with an unreadable label is blocked, a password-encrypted file being one example. The connector's log records the reason: look for `read_blocked_by_sensitivity_label` (files) or `mail_blocked_by_sensitivity_label` (email), and read the line's `code`, which names the cause.